An application that lists the pages Claude found with the web search tool on the Messages API can read them from the response. Find the `web_search_tool_result` block, whose `content` is a list when the search succeeded. For each entry, the page address is in `url`, the page name is in `title`, and the time of the site's last update is in `page_age`. A fourth field, `encrypted_content`, holds encrypted data to return in later turns. Every such entry has the type `web_search_result`.